**How do I read the base URL from `AnthropicBackend` now?**

I'm fairly new to Java, and I inherited a service that calls Claude. After upgrading the Claude Java SDK to the release that uses API version `2026-10-21`, the compiler can't find `getBaseUrl()` on our `AnthropicBackend` object. Is the value still available somewhere, and will it be different?

**Answer:** It is still available, and it is the same value. `getBaseUrl()` was removed from `AnthropicBackend` in that release, and `baseUrl()` is the method to call. Since `baseUrl()` returns what `getBaseUrl()` used to return, renaming the call is the whole fix:

```java
// Before
backend.getBaseUrl();

// After
backend.baseUrl();
```